**Repository confirmation for production-derived eval cases**

Repository confirmation is an extra question asked while a Claude app eval's inputs are being approved, and it applies when those inputs were sourced from production data. The app's owner is asked whether they are comfortable with this exact set of cases living in their repository. It is attached to the approval step, where the owner is already looking at the actual cases to judge whether they represent real traffic.